A platform engineer named Tomás works at a logistics firm whose systems run on Google's cloud. His manager has asked him to find a demonstration in which an AI model and several supporting tools are combined on a single project, and to report which tools appear.

One candidate is "Building with Claude on Google Cloud," a session from Code with Claude. Its live build of a feedback app was described as "using Claude and Google Cloud alongside subagents, MCP servers, and custom skills." Tomás can therefore list five ingredients for his manager: Claude, Google Cloud, subagents, MCP servers and custom skills. The session fits the request because all five were named for the same app, which was billed as going from zero to deployed in thirty minutes. A recording is linked from the session's page on claude.com.